**Why the step from Claude Sonnet 5 works only upward**

Move a conversation from Claude Sonnet 5 to its successor and the reasoning is kept; let a server-side fallback send it back and the newer `thinking` blocks are dropped for that call. Reading is directional. Claude Sonnet 5.5 takes in blocks from Claude Sonnet 5, Claude Haiku 5.5, Claude Haiku 4.5, Claude Opus 4.8 and earlier models. Its own output has five other readers: Claude Sonnet 5.6, Claude Opus 5.6, Claude Opus 5.5, Claude Mythos 5.2 and Claude Fable 5.2.